Telling Claude that a browser action was never run, because an earlier one in the turn failed, takes a small dictionary in Python. In your own loop over the beta browser toolset of the Claude Python SDK, copy the skipped call's `id` and `toolset_name`, mark the answer as an error, and use the required text as content. The dictionary is an ordinary `tool_result` block, appended to the turn's `results` list:

```python
results.append(
    {
        "type": "tool_result",
        "tool_use_id": call.id,
        "toolset_name": call.toolset_name,
        "content": "Not executed: an earlier action in this turn failed.",
        "is_error": True,
    }
)
```